The person who commits budget and the person who answers for data risk each tend to end up holding a decision in a Claude Enterprise rollout, even though neither may be the administrator with the Owner role. The budget holder usually takes the decision on caps and escalation, called Spend. Whoever is answerable for data risk usually takes the decision on measurement and retention, called Visibility. Of the five rollout decisions, these two most often move past the Owner.